An in-house counsel at a regional grocery company gets a one-off complaint letter that matches none of her open disputes. After reviewing it, she decides it deserves neither a new file nor a connection to an old one, and she wonders whether keeping it will alter her list of active cases.

With the `demand-received` skill, from the litigation-legal plugin in Anthropic's claude-for-legal repository, it will not. The skill triages inbound demand letters and calls this outcome standalone. When the user confirms that path, the letter is left in this folder and the matter portfolio does not change:

```
~/.claude/plugins/config/claude-for-legal/litigation-legal/inbound/
```

That is where the skill already wrote its triage, as `inbound/[slug]/triage.md`, alongside a copy of or link to the letter as `inbound/[slug]/incoming.[ext]`. For a standalone demand, the skill takes no further action.